**Q: We automated ZDR onboarding through the API last quarter. Is there a different call for marking someone eligible for EFS, and does it always take two requests?**

The marking call is shared. To mark a user profile as eligible for Enterprise Frontier Safeguards (EFS) through the Claude Platform API, send the same request you use for zero data retention (ZDR).

Two requests aren't always needed. If the customer already has a user profile, you only mark it. If they have none, you can create the profile and then mark it, or create and mark it in a single request. Whichever route you take, keep the user profile ID with your customer record and wait for Anthropic's approval.